# Updating a domain entry in the Claude Tag API

A domain entry in a Claude Tag Bundle has two parts: `match`, an object whose lists select requests, and `action`, which is `{"type": "allow"}` or `{"type": "block"}`. The Claude Tag API, a beta available only to Claude Enterprise organizations, updates an entry with `POST /domains/{domain_id}` under `https://api.anthropic.com/v1/organizations/claude_tag/bundles/{bundle_id}`. The request carries `match`, `action`, or both.

Updates are partial. An omitted field keeps its stored value, and this holds inside `match` too, so an update that sends only `methods` leaves `path_patterns` alone. Lists themselves are not merged: a list in the request replaces the stored one.

Changing an entry from allow to block, or from block to allow, has an extra requirement. The request with the new `action` must also contain `ports`, `methods`, and `path_patterns` inside `match`. Without them, the API returns `400` with no error code. This Python SDK call meets the requirement and converts an allow entry into a block entry for every request to its hosts:

```python
client = anthropic.Anthropic()

domain = client.beta.organization.claude_tag.bundles.domains.update(
    "apr_01Tk7mWb4XcQ9dF2yLs8Vn3e",
    bundle_id="capp_011CZkZjLP1cWxj5EtMmdgbq",
    match={"ports": None, "methods": None, "path_patterns": None},
    action={"type": "block"},
)

print(domain.action.type)
```

The entry's ID is the positional argument and `bundle_id` is a keyword. The call returns the updated entry, whose `action.type` holds the new action.

A response holds more fields than an update takes. When an entry that you read becomes the basis of an update, keep only `match` and `action`, and remove `match.condition`, because the API can't set that field.